**Half our engineers point Claude Code at Amazon Bedrock. It still runs on their laptops, so those count as local sessions in the Compliance API, right?**

Running on a laptop isn't enough. Claude Code sessions that go through a third-party cloud platform are not captured in Compliance API session transcripts, and that applies to Amazon Bedrock, Google Cloud, and Microsoft Foundry alike.

Authentication matters too. A Claude Code session authenticated with a Claude Console Developer API key is also left out. The local session endpoints return Claude Code sessions that users run on their machines while signed in with their Claude Enterprise account, so check how each engineer authenticates and which platform their sessions run through.